**Q: I keep hearing "control plane" and "data plane" about Claude agents. What falls under each, and why should I care?**

The terms sort Claude API resources by the tool that handles them best. The control plane covers agents, environments, skills, vaults and files, and it suits Anthropic's `ant` CLI. The data plane covers sessions and events, and it suits the SDK.

| Plane | Resources | Tool |
|---|---|---|
| Control | agents, environments, skills, vaults, files | `ant` |
| Data | sessions, events | SDK |

The division isn't a capability limit. The CLI and the SDK call the same API, so the split tells you where a call should live: in your repo, CI and terminal, or in application code.